Rewriting an earlier message, swapping a tool, or editing the `system` prompt partway through a Claude Fable 5.2 conversation leads to a 400 error once a `thinking` block from after that content is passed back. Resending the same body fails again. Every thinking block from Claude Fable 5.2 holds only for the `system` prompt, `tools` and messages that preceded it, and the test that enforces this is called the prefix check.